A single question carrying 5 subparts counts as 5 questions, which exceeds the cap of 2-3 answerable prompts per turn in the setup interview for Anthropic's `product-legal` plugin from the claude-for-legal repository. The practical check is scrolling: if the user must scroll to answer, the batch is too large. Structured tap-through questions are favored where possible because they require neither scrolling nor typing. Claude is given this batch-size rule by the plugin's cold-start-interview skill.